The User-Agent header is one that integrations built on Claude Platform's Usage and Cost Analytics API (beta) should set. It helps Anthropic understand usage patterns. An example value gives an application name, a version, and a URL in parentheses:

```text
User-Agent: YourApp/1.0.0 (https://yourapp.com)
```